Keeping the prompt cache intact through a multi-request task on the Claude API rules out certain mid-task edits. One of them is adjusting the token allowance that the model paces itself against, since a change partway through invalidates the cache. That allowance is the task budget, available in beta on some current Claude models and requiring streaming. The rule that follows is to pick the task budget for the first request and not alter it afterward.